**Three results, two places, one numbering**

Suppose a Claude Messages API request holds two `search_result` blocks in its first user message and one more inside a later tool result. Reading from top to bottom, they are numbered 0, 1 and 2, and the count does not restart at the tool result. A citation of the second passage in that first message reports 1, and a citation of the tool's passage reports 2. The number arrives in the `search_result_index` field of the `search_result_location` citation.